Seven parts make up the productivity report that a team gets by combining Linear data with Claude Code metrics. It opens on an executive summary with velocity improvements and moves to usage patterns and engagement metrics. Third come Linear issue completion metrics, which are to use actual Linear data. Cost analysis with visualizations follows, then actionable insights based on tool usage patterns, a before/after Claude Code productivity comparison, and finally recommendations for optimization. The request for this structure comes from the Claude Code ROI report generation prompt in anthropics/claude-code-monitoring-guide.